**`ccr_agent_proxy_profile_bound` and its counterpart**

`ccr_agent_proxy_profile_bound` is the Activity Feed event for attaching a Claude Tag Bundle, and it is the only event recorded when the attachment is made with the beta Claude Tag API. `ccr_agent_proxy_profile_unbound` is the event for detaching one. Both hold the agent ID, which identifies the Slack channel or workspace, in `scope_id` instead of `agent_id`. Removing a channel detaches its Bundles with no event for each, so treat `ccr_agent_deleted` as detaching them all.